A reporting job that calls Claude every half hour with the same long prefix would find a 5-minute cache entry expired each time. Five minutes is what automatic caching provides when the top-level `cache_control` field names no lifetime, at a write price of 1.25 times base input. An hour-long entry bridges the gap, and writing it costs 2 times base input. The Messages API setting that selects it is the `ttl` key:

```json
{ "cache_control": { "type": "ephemeral", "ttl": "1h" } }
```